**Improving Claude's output in another language**

*Claude's Italian replies in my app are correct but a bit stiff. Do the usual prompting tricks even apply outside English, or do I need a whole different approach?*

They apply. General prompt engineering techniques, the methods for writing instructions that get better results from Claude, also improve multilingual output, and Anthropic's Prompt engineering overview is the place to find them. Add a few language-specific practices on top. Name the input and output languages explicitly, which improves reliability. For fluency, which is your complaint, ask Claude to use "idiomatic speech as if it were a native speaker." Submit text in its native script rather than transliterated, and consider cultural and regional context, since effective communication often takes more than pure translation.